**I've always added "double-check your work" and some capital-letter warnings to my prompts. Surely that can only help with newer Claude models?**

It can hurt. Anthropic counts such lines among the prompting anti-patterns that hobble frontier Claude models and can increase costs. Verification rituals such as "double-check your work" or "verify twice before responding" are often taken literally and can waste tokens; with Opus 5 on a customer support benchmark, "verify twice" duplicated the order lookup on every refund. Thoroughness and emphasis boosters such as "Be maximally thorough" or "CRITICAL: YOU MUST ALWAYS…" can lead to verbosity and extra tool calls. Mandatory procedures and scratchpad scaffolds such as "think step by step in a scratchpad" can stack on top of the model's native reasoning and use unnecessary tokens.